An engineer at a company making a pharmacy-shelf stocking assistant calls Claude from her terminal every day. Asked to pull the list of people in the company's organization, she assumes her everyday sign-in is the tool for it.

A usual `ant` CLI sign-in works in one workspace. Managing the organization, such as with the organization commands for the Admin API, calls for an admin sign-in with the `org:admin` scope. Two conditions apply: she needs the latest version of `ant`, and she needs the admin role to sign in with that scope.

With both in place and an admin session set up, this command lists the organization's members:

```bash
ant organization:users list
```

The extra reach deserves care. An admin sign-in isn't limited to one workspace and can make changes across the whole organization.